**`content_scan.assessment` and `content_scan.reason` (Plugins API)**

`content_scan.assessment` is the verdict of a plugin scan in the Claude Enterprise Plugins API. It is set when `status` is `completed` and is `null` otherwise.

| Value | Meaning |
| --- | --- |
| `pass` | Nothing found |
| `warn` | Something found that does not block use, or a failed scan that was allowed in claude.ai |
| `fail` | Something found that blocks use |
| `unknown` | No verdict |

`content_scan.reason` names the main concern for `warn` or `fail`, or is `null` if the scan reported none. With `status` `errored`, it explains why there is no assessment. Otherwise it is `null`.